**Quickest way to get a Python FHIR API project started with Claude for Healthcare?**

Run the quick start script from the fhir-developer skill in Anthropic's Claude for Healthcare plugin:

```bash
python scripts/setup_fhir_project.py my_fhir_api
```

The command scaffolds a new FastAPI project. It comes with models that follow Pydantic v2 patterns, helpers for OperationOutcome (the FHIR resource the skill uses for error responses), and CRUD endpoints (create, read, update, delete) for the Patient resource. Anthropic marks the whole plugin as experimental: it is under active development, provided as-is for evaluation against test or sandbox systems, and not validated for clinical use.